The projection `{"_id": 0}` removes the `_id` field from MongoDB query results, and it belongs in a host-side custom tool handler for Claude Managed Agents, meaning the code in your own process that answers the agent's tool call. A raw MongoDB ObjectId is not JSON-serializable, while the tool result is sent to the session as JSON text. In this Python handler, `notes` is a pymongo collection.

```python
def run_find_notes(args: dict) -> dict:
    flt = {"tag": args["tag"]} if args.get("tag") else {}
    return {"notes": list(notes.find(flt, {"_id": 0}))}
```